A newly hired privacy analyst reads her employer's policy and notices that it doesn't describe what the teams actually do. She asks how a careful company ends up here.

The policy-monitor skill in Anthropic's privacy-legal plugin (repository anthropics/claude-for-legal) offers an explanation: privacy policies drift from practice in one direction, with practice moving forward while the policy stays behind. It gives three examples. A privacy impact assessment (PIA) approves a new data category. A data processing agreement (DPA) is signed with a subprocessor not listed anywhere. A triage result marks a new use case conditional, with a disclosure requirement that the policy doesn't yet make. Months later, someone reads the policy and finds the mismatch. The skill aims to catch this earlier, through a weekly crawl of the outputs folder or a direct question about a planned practice, both run with `/privacy-legal:policy-monitor`.